The LILT plugin for Claude, a translation plugin in the Claude marketplace with the tagline "High-quality translation with human verification," provides five tools. Its listing names them in this order:

- `translate_text`
- `translate_files_with_verification`
- `get_credit_balance_information`
- `check_job_status`
- `download_job`

Two of the five names begin with `translate_`, two end in or contain `job`, and one refers to a credit balance.